Farah keeps the books for a landscaping business and is nervous about letting an assistant edit the year's forecast. She wants to know why a change is proposed before it happens, and she wants a way back if the result looks wrong.

Claude for Excel, the workbook sidebar available on all paid plans, gives her both. First, she can ask Claude to explain its reasoning before making changes, for example by writing, "Walk me through your thinking before you edit anything." A request to walk through its thinking is always open to her.

Second, if something doesn't look right after a change, she can use undo, with Cmd+Z or Ctrl+Z. The limit to remember is that undo reverses most actions, not necessarily all of them, so asking for the reasoning first is useful for edits she cares about.